Six months into a protein engineering project, a staff scientist notices that nobody has opened the planning folder since the kickoff. He wants to know which files were supposed to stay in use. Skill 9, the Meta-Framework of the scientific-problem-selection skill in Anthropic's bio-research plugin, names four living documents, meaning files meant for ongoing use after planning ends, in line with its principle "Update as you learn."

Two follow a schedule: `Decision_Tree.pdf` is updated monthly and `Risk_Matrix.xlsx` is updated quarterly. The other two are labelled by circumstance: `Adversity_Playbook.pdf` is consulted in a crisis, and `Parameter_Strategy.pdf`, which records the project's fixed and floating parameters, is revisited if the researcher is stuck. He can set a monthly reminder and a quarterly reminder for the first pair and keep the second pair easy to find.